`agent.tool_use`, `agent.mcp_tool_use`, and `agent.custom_tool_use` events in Claude Managed Agents (beta) carry the field `evaluated_permission`, which is where you find tool calls that the server denied or paused. Its spelling depends on the SDK language:

```
default:     evaluated_permission
Java, PHP:   evaluatedPermission
C#, Go:      EvaluatedPermission
```

For a multiagent session, list the events of each thread as well.